**Decision guide: how strongly to limit Markdown in Claude's responses**

Markdown is the markup that produces headings, bullets, bold and italics. Developers using the Claude API can reduce it at several levels of strength, and the right level depends on the model and the content.

**You want paragraphs and have no finer preferences.** Describe the target positively. "Your response should be composed of smoothly flowing prose paragraphs" is the wording to prefer over "Do not use markdown in your response," because telling Claude what to do steers format more effectively than telling it what to avoid.

**You want to mark which parts are prose.** Use an XML format indicator, a tag whose name describes the style of its contents:

```text
Write the prose sections of your response in <smoothly_flowing_prose_paragraphs> tags.
```

**You need element-by-element control over long-form writing.** Write detailed guidance inside an `<avoid_excessive_markdown_and_bullet_points>` block. It asks for flowing prose in complete paragraphs, keeps Markdown mainly for inline code, code blocks and simple `##` and `###` headings, and discourages bold and italics. Lists are allowed in two cases: the items are truly discrete and a list is the best format, or the user explicitly asks for a list or ranking.

**Your model is Claude Fable 5.1.** Leave the detailed block out, or replace it with a shorter formatting rule. This model uses formatting sparingly already, and depending on the model, a prompt that strict can suppress structure that the content needs.

**Your model is Claude Sonnet 5.6 and you want lists.** Delete the rules against them. Claude Sonnet 5.6 follows formatting instructions very closely, so a ban on lists works against the output you are after.